SEP-3415, the Events extension for the Model Context Protocol (MCP, created 2026-10-05), has events and tools compose at the application layer. An event arrives, the agent reasons about it, and the agent may then call tools in response. The extension does not prescribe how events are wired to tools. Events may trigger LLM reasoning, but whether the model is invoked for a given event is the client's decision, and the server has no control over it.